**Claude and FedRAMP High on Vertex AI**

The Federal Risk and Authorization Management Program, known as FedRAMP, provides a standardized approach to security assessment for federal cloud services. On April 2, 2025, Anthropic announced that its Claude models had been authorized for FedRAMP High workloads through Vertex AI, a platform of Google Cloud. The same announcement covered a second authorization, Department of Defense (DoD) Impact Level 2 (IL2). Anthropic said that the two authorizations let federal civilian agencies and defense organizations use Claude while meeting their strict regulatory compliance requirements.

For federal agencies, Anthropic described the scope by level, by field and by kind of data. The level is any Vertex AI environment authorized up to FedRAMP High. The fields it named were healthcare, law enforcement, finance, and emergency services. The data is sensitive unclassified data, whose compliance requirements agencies can maintain while they use Claude.

Anthropic also stated what the authorizations let agencies do. They could build AI applications and workflows while staying in compliance with stringent security standards, and they could support digital transformation initiatives with what Anthropic called "frontier AI capabilities." These statements applied to Claude as delivered through Google Cloud's Vertex AI, the platform named in the April 2025 announcement.